A freelancer starting a client's first integration with Claude has no language preference and just wants to know what to install. In its framework phase, the `build-mcp-server` skill from the mcp-server-dev plugin names the official TypeScript SDK, `@modelcontextprotocol/sdk`, as the default choice for building a Model Context Protocol (MCP) server in TypeScript or JavaScript. The reasons it gives are that this SDK has the best spec coverage and is first to get new features. The skill acknowledges that other frameworks exist, but tells Claude to recommend one of two, this SDK or FastMCP 3.x for Python, because they have the best MCP-spec coverage and Claude compatibility. With nothing pulling the freelancer toward Python, the TypeScript SDK is the recommendation.